# Questions and answers for html-plan authors

These answers concern the html-plan skill in the html-plan plugin (anthropics/claude-plugins-community), which writes a plan as an HTML page of custom blocks and bundles it with the script `runtime/pack.mjs`.

**How large can a `doc-flow` be?**
The block, which shows parts and how they connect, is meant for 12 nodes or fewer, arranged in 2–3 columns. Its text has node definitions, grid rows and labelled arrows:

```html
<doc-flow caption="Two stores feed one function.">
<script type="text/plain">
api  = API / routes.ts
db   = scheduled_messages [db]
+ wk = Worker / worker.ts [green]
| api | db |
| . | wk |
api -> db : insert
wk -> db : claim
</script>
</doc-flow>
```

**What checks a block's text before the page reaches a browser?**
`pack.mjs` lints every block, using the same parsers as the browser, and it also examines how the plan's tree is shaped.

**Why was no file written?**
Errors halt the write. Warnings are a different matter: they mark budgets for words and phone width, and the author either fixes them or accepts them knowingly.

**Where does cited code come from?**
For blocks with `src=` and for call-row excerpts, the packer reads from `--root`, or from git when the block gives `ref=`. Given several `--root` folders, it tries each in turn and finally the location beside the page.

**What if the page will be embedded in a host that adds its own document shell?**
Pass `--artifact`. Besides the usual packed file, the script then writes `plan.artifact.html`, a version of the page that leaves out its own `<html>` and `<body>`.